**Expected audience values for Claude Tag federated tokens: gateway, AWS, Google Cloud?**

The `aud` claim of a Claude Tag identity token is a one-element array whose value depends on where the token goes.

- **A gateway you connected:** the HTTPS address you registered, such as `https://gateway.example.com`. The console accepts only a bare host on the standard port and stores it in lowercase.
- **AWS:** `sts.amazonaws.com`, which every organization's tokens share.
- **Google Cloud:** your workload identity provider's full resource name, for example `//iam.googleapis.com/projects/123456789/locations/global/workloadIdentityPools/claude/providers/agents`.

None of these values identifies your organization, only the destination, so also check the token's `sub` claim, which names your organization and agent.